# Myths and facts about `org:admin` credentials for the Claude Admin API

An `org:admin` OAuth token reaches nearly all Admin API endpoints of a Console organization. People get one through an `ant` CLI login, and automation gets one through workload identity federation. Several beliefs about both routes are wrong.

**Myth: a setup script can create the admin federation rule.** The rule with `oauth_scope: org:admin`, aimed at a service account whose `organization_role` is `admin`, must be made by a person in the Claude Console.

**Myth: CI code has to exchange and renew tokens itself.** Export the federation variables and build the client with no arguments. The SDK or CLI handles the exchange and refreshes ahead of expiry.

**Myth: the service account ID is mandatory.** `ANTHROPIC_SERVICE_ACCOUNT_ID` (`svac_...`) can be left out. A job sets the rest:

```bash
export ANTHROPIC_FEDERATION_RULE_ID=fdrl_...
export ANTHROPIC_ORGANIZATION_ID=<org-uuid>
export ANTHROPIC_IDENTITY_TOKEN_FILE=/path/to/jwt   # or ANTHROPIC_IDENTITY_TOKEN
```

**Myth: one GitHub Actions JWT serves the whole job.** Those tokens include a `jti` claim, and by default such a JWT is good for one use. Each new process and each refresh needs a fresh one in the file. When a job chains several `ant` commands, a federation profile fits better, since it keeps the access token between them.

**Myth: logging out is the normal way to end an interactive admin session.** The normal way is `unset ANTHROPIC_AUTH_TOKEN` followed by `ant profile activate` for the profile that was active earlier (or a different one, if none or `admin` was marked). `env -u ANTHROPIC_BASE_URL ant auth logout --all` is for machines with no other profile, and it deletes all profiles and credentials.